**Field notes: preparing a railway museum's documents for Claude**

*Monday.* The collection holds PDFs of timetables, route maps and locomotive diagrams. Volunteers will question them through the Claude API. I began by writing down what happens to each file. First, the system extracts the contents, producing an image of every page plus the text found on that page. Second, Claude analyzes the text and the images. Third, it uses that material in its reply when the material is relevant. All active models support PDF processing.

*Tuesday.* A volunteer asked whether the route maps and boiler diagrams are out of reach, since they contain few words. They are usable. Each page is converted into an image that arrives with the page's text, so charts, diagrams and similar non-textual content can be the subject of a question. The limitations of other vision tasks apply to PDFs as well.

*Wednesday.* I sorted the files by quality, using three best practices as tests:

- Is the text clear and legible? Faded timetables went back for a cleaner copy.
- Is every page upright? The fold-out maps were stored sideways and have been rotated.
- Are the fonts standard? The newsletter editor agreed to drop the ornamental typeface in future issues.

*Thursday.* I wrote two rules for prompts. The PDF goes ahead of the text in the request, so our tool puts the `document` content block first and the volunteer's question after it. Page references use logical page numbers, the ones displayed in a PDF viewer. A typical question now reads: "What does the diagram on page 7 show about the valve gear?"